Outer mTLS and OAuth are the two layers that accompany inner TLS on each request through an MCP tunnel on Claude Platform (research preview). Outer mTLS, combined with IP validation, sits between Anthropic and the transport provider and stops unauthorized clients from reaching the tunnel. OAuth lives on each Model Context Protocol (MCP) server and stops authenticated tunnel traffic from using MCP tools without authorization. All three layers are independent.